# How to Recover After the mcpdo Daemon Crashes

In MCP Inspector v2, `mcpdo` commands share MCP connections through a background process named `mcpdod`. When that process dies without a clean stop, recovery takes little work.

## 1. Know what was lost

For every open connection, the daemon kept in memory the live MCP connection, the child process in the case of a stdio server, the resolved configuration (including stdio `env:` values taken from the secret store), and the OAuth tokens in use for HTTP connections. After a crash, all of its connections are gone. The stdio servers lose their stdin, which normally makes them end.

## 2. Know what survived

Stored OAuth tokens and secrets are not affected by the crash.

## 3. Let mcpdo clean up

The next `mcpdo` command starts a fresh daemon, which clears the stale socket, reclaims the lock and writes a new token, so none of that is manual.

The lock is `mcpdod.lock`, an `O_EXCL` lock that ensures only one daemon wins when two start together. Reclaiming applies only to a lock whose daemon is dead, and a daemon that is still alive is never taken over.

In shared mode, the default, the token is a random 256-bit value generated by the command that starts the daemon and handed over in the daemon's environment. The daemon publishes it in `mcpdod.token` with mode `0600` in the daemon directory, so your other shells can read the new value. Any `mcpdo` command run by your user can read the file, which makes its permissions the trust boundary.

## 4. Reconnect

The new daemon does not bring the old connections back. Run `mcpdo connect` again for each server you were using.